draft-post belongs to the Beehiiv plugin in the Claude marketplace and writes a new beehiiv post draft in the publication's own voice. It can start from five kinds of material: notes, a transcript, an outline, a link or a topic. The listing says to use it when someone wants a new issue or their first post. What it produces is a draft.